**Test connection shows our allow verdict, so the protocol side works. What else should we decide before production?**

Beyond the wire protocol, an AI security server for Inference hooks (Claude Enterprise only) involves four design choices:

1. **Deduplication.** Treat the `webhook-id` header as an idempotency key, since a connection-failure retry reuses it.
2. **Verdict records.** Store each verdict with its `reference_id`, then join on it to the `inference_hooks_request_denied` activities in the Activity Feed.
3. **Archiving, if you want it.** A server that always returns `{"action": "allow"}` and persists the frame after responding captures transcripts in real time.
4. **Denial text.** Write `deny_reason` for the blocked user, within 500 characters, saying what to change.

If your test server accepts unsigned requests, add signature verification before enforcing.